**With `always_allow` in Claude Managed Agents, who actually runs my custom tool? Does Anthropic execute it for me?**

Your application still runs it. The `always_allow` permission policy means a tool executes automatically, with no pause for approval. For a custom tool, which lives in your code, that takes the form of the call being sent to your application marked `allow`. You then execute it and reply with a `user.custom_tool_result` event.

You get this behavior without configuring anything, since `always_allow` is the default for custom tools. It is also the default for the prebuilt `agent_toolset_20260401` tools such as `bash` and `write`. MCP toolsets are different: they default to `always_ask`. To have calls checked, set `always_ask` or `auto` explicitly as the `permission_policy`.